# Decision guide: prompts, artifacts and retries in Claude Code 2.1.292 and 2.1.293

Each question below matches a situation to the behavior these Claude Code releases introduced.

**Will an interpreter command with an environment variable prefix ask first?**
Under 2.1.292's improved sandbox auto-allow, it runs unprompted if strict sandbox mode is set in user, managed or `--settings` settings. An example of such a command:

```bash
FOO=bar python3 app.py
```

**Will a routine ask before publishing an artifact?**
That depends on the artifact. From 2.1.292, scheduled and Run now routine runs publish a new artifact that only the user can see without asking for approval. An artifact that requests connectors or other access still asks.

**How many published artifacts can Claude list?**
The Artifact tool's listing went from 50 to as many as 200 at once in 2.1.292, and Claude can also see how many published artifacts the user has.

**Which library versions does an artifact use?**
Since the 2.1.293 improvement, Claude pins libraries in artifacts to exact versions. The versions it pins are two weeks old or older.

**Should the retry delay be changed?**
When a request fails as overloaded (529), Claude Code retries with a backoff. Anyone who wants that backoff to start from a longer base delay can set the environment variable added in 2.1.292, `CLAUDE_CODE_OVERLOADED_RETRY_BASE_DELAY_MS`. It is described for overloaded (529) requests specifically.